# Forum thread: "Which computer tool for Claude Haiku 5.5 across two platforms?"

**renata_k:** We run one computer use agent on both the Claude API and Amazon Bedrock. It declares `computer_20250124` for Claude Haiku 4.5, and Claude Haiku 5.5 gives me a 400. What do I replace it with?

**devin:** Use `{"type": "computer_toolset_20260801"}` as the `tools` entry and drop the `computer-use-2025-01-24` beta header. Then work through the migration steps for `computer_20251124`, because the request and the agent loop need further edits.

**renata_k:** A teammate says `computer_20251124` itself still works.

**devin:** On Amazon Bedrock, yes. There, Claude Haiku 5.5 takes either the toolset or `computer_20251124` paired with the `computer-use-2025-11-24` beta header. That allowance is stated for Bedrock, so for one configuration on both platforms I'd go with the toolset.

**oyelaran:** Check zoom before you deploy. The toolset has it enabled unless you say otherwise. If your VM harness can't zoom, add `"configs": {"zoom": {"enabled": false}}`.

**renata_k:** Noted. One more thing: we set `tool_choice` to `any`, and the Claude Haiku 5.5 response goes straight to a tool call with no thinking block.

**oyelaran:** That's expected. A forced call, whether through `any` or a named tool, skips thinking on this model. Switch to `tool_choice: {"type": "auto"}` and describe in your prompt when to use the tool. Once thinking blocks appear, have the loop send them back untouched together with the tool results.